A freelance integrator is building a sync job for a dental chain that keeps its shared Zoom Contact Center assets sorted into categories. The job must read them, edit them and clear out old ones. He searches for an update permission for assets and finds none.

The Zoom plugin in Anthropic's knowledge-work-plugins repository explains this through its granular scopes reference, which maps endpoints to OAuth scopes (permission strings). The Asset Library group has one resource, `asset_library`, and three scopes:

- `contact_center:read:asset_library:admin` lists or gets assets and asset categories.
- `contact_center:write:asset_library:admin` creates, updates or duplicates an asset, and creates or updates an asset category.
- `contact_center:delete:asset_library:admin` deletes an asset or an asset category.

Updates fall under the write scope, so no update scope appears for this group. His job requests all three.